**`tool_result` content: JSON is optional, the wrapper is useful**

`tool_result` blocks on the Claude Messages API have a `content` field with no requirement to hold JSON. Even so, when fine-grained tool streaming yields input that will not parse, placing the raw string inside a single-key object such as `{"INVALID_JSON": "<the unparseable input you received>"}` has two benefits. Claude is told without ambiguity that the application received invalid JSON, and the original input is preserved for debugging. The object is sent serialized as a string. A strict tool call whose block stays open is excluded and is dropped from the next request.